**Why set `max_tokens=1024` when I only want two sentences back from Claude Haiku 5.5?**

*I was given this Python snippet for a time-sensitive summary and the limit looks far too generous.*

```python
import anthropic

message = anthropic.Anthropic().messages.create(
    model="claude-haiku-5-5",
    max_tokens=1024,
    output_config={"effort": "low"},
    messages=[
        {
            "role": "user",
            "content": "Summarize this customer feedback in 2 sentences: [feedback text]",
        }
    ],
)
```

The 1024 is deliberate: it leaves room for thinking, even though the requested summary is short. Brevity comes from the prompt wording, "in 2 sentences", and speed comes from the model choice plus `output_config={"effort": "low"}`, which runs Claude Haiku 5.5 at its cheapest and fastest effort level.

Keep in mind that `max_tokens` is a hard limit in the Messages API. A response that reaches it is cut off, perhaps mid-sentence or mid-word.